**I've always pasted full URLs when cross-linking help articles, since they seem sturdier. Does the /kb-article skill agree?**

It doesn't, for links that stay inside the knowledge base. The /kb-article skill, which drafts knowledge base (KB) articles as part of the customer-support plugin in Anthropic's knowledge-work-plugins repository, recommends relative links for pointing from one KB article to another. Its stated reason is that relative links "survive restructuring better than absolute URLs." The full URLs you have been pasting are absolute URLs, so by the skill's reasoning they are the kind more likely to fail when the knowledge base is reorganized. The recommendation is worded for links within the KB.